**Three ways a grader misjudges an answer**

An eval of a Claude API application needs a function that converts each model output into a score. That function is the grader. It may be an exact match, a unit test, a check of the end state of an environment, or an LLM judge (a model that rates the output). A grader can go wrong by measuring the wrong thing, by rejecting correct answers, or by accepting incorrect ones.

Measuring the wrong thing comes from drift between prompt and grader. A prompt requests "at least three examples" while the grader passes only four or more. Another prompt requests an explanation while the grader inspects only the final number. Such mismatches penalise a model for following its instructions.

Rejecting correct answers is the typical failure of exact and substring matching. Whitespace, casing, `4` versus `4.0`, markdown fences, units, thousands separators and a sentence wrapped around the answer can all break a literal comparison. The remedy is to normalise both sides or to accept a small set of equivalent forms. This Python sketch handles some of those cases:

```python
def normalise(text):
    text = text.strip().strip("`").strip().lower().replace(",", "")
    try:
        return float(text)
    except ValueError:
        return text

def grade(output, expected):
    return normalise(output) == normalise(expected)
```

It does not handle units or surrounding sentences, which need their own rules.

Accepting incorrect answers is the risk with test-based graders whose tests are too thin. The probe is to write an answer that is plausible but deliberately wrong, run it through the tests, and confirm that it fails.